A food-truck collective is about to put its prep-list agent's receiver on a spare server, and the developer wants everything in place before the first launch.

For a webhook-triggered self-hosted worker in Claude Managed Agents (beta on the Claude API and Claude Platform on AWS), the handler host needs four things. Two are the environment ID and the environment key, which the Python sample reads from `ANTHROPIC_ENVIRONMENT_ID` and `ANTHROPIC_ENVIRONMENT_KEY`. The third is the webhook signing key, which the handler uses to verify incoming payloads:

```bash
export ANTHROPIC_WEBHOOK_SIGNING_KEY="whsec_..."
```

The fourth is a working directory that already exists and that the handler's user can write to. The samples use `/workspace`. On macOS the root volume is read-only, so the developer creates `~/workspace` instead and uses the full path printed by `echo ~/workspace`, since the SDK doesn't expand `~`.